Ingrid, a hobbyist building a Linux app for her chess club's Zoom video sessions, has pulled three numbers out of the frame for each pixel. She now needs the arithmetic that turns them into red, green and blue.

The `convertYUV420ToRGB` function in the Zoom plugin's SDK wrappers guide (`anthropics/knowledge-work-plugins`) uses ITU-R BT.601 conversion: R = Y + 1.402·V, G = Y − 0.344·U − 0.714·V, and B = Y + 1.772·U. At this point U and V have already had 128 subtracted.

```cpp
// ITU-R BT.601 conversion
int R = qBound(0, (int)(Y + 1.402 * V), 255);
int G = qBound(0, (int)(Y - 0.344 * U - 0.714 * V), 255);
int B = qBound(0, (int)(Y + 1.772 * U), 255);

image.setPixel(x, y, qRgb(R, G, B));
```

Qt's `qBound` clamps each channel to the range 0–255. `image.setPixel(x, y, qRgb(R, G, B))` then writes the color into the `QImage` at that pixel.